A teammate renamed things while tidying a shared workstation at a pottery-supply shop, and now the product-description script sets `ANTHROPIC_PROFILE` to a login name that is gone. The machine has a perfectly good active profile, and nothing on screen mentions the missing name, so the owner can't see why Claude API calls fail.

The workstation runs an `ant` CLI version before 2.17.0. Those versions skip a nonexistent profile named in `ANTHROPIC_PROFILE` with no note, and they don't try the active profile either. With no key, token, federation variables or platform settings present, the request goes out with no credential at all.

`ant profile list` shows the real names, so the variable can be corrected, or `ant auth login --profile <name>` creates the missing profile. From `ant` 2.17.0 the same mistake is an error, unless `ANTHROPIC_API_KEY` or `ANTHROPIC_AUTH_TOKEN` is set.